**Why the KMS key registration section may be hidden on Claude Platform on AWS**

If you cannot find where to register an AWS KMS key on the Claude Console page at `platform.claude.com/data-controls/retention`, check the dropdown menu at the top. Registration on Claude Platform on AWS is displayed while that menu is set to **Organization**, and it needs the Admin role. Switching the menu to a workspace serves the next step, in which you pick an already registered key under **Encryption key** to attach it. The registration area is the **Encryption keys** section of the Data retention page.